**What happens if I launch Claude Code with `--model` pointing at a model my Enterprise admin turned off? Does it crash?**

It starts anyway, on a model you are allowed to use. When a Claude Enterprise admin has disabled a model in the claude.ai admin console and you name it with the `--model` flag, the `ANTHROPIC_MODEL` environment variable, or the `model` setting, Claude Code shows this notice:

```
Model "<name>" is restricted by your organization's settings. Using <model> instead.
```

The notice names both the model you asked for and the replacement. The restricted model is also hidden from the `/model` picker, so you won't see it listed there. Organization model restrictions require Claude Code v2.1.187 or later.